Ruby LSP for Claude Code is set up by installing the plugin and ensuring that Ruby 3.0+ is available in the environment. The `ruby-lsp` gem, which is the Ruby package for the language server, can be installed from the command line:

```
gem install ruby-lsp
```

Alternatively, it can be added to the project's Gemfile:

```ruby
gem 'ruby-lsp'
```

Once the plugin is enabled, Claude Code automatically gains Ruby code intelligence.